The Cyber Verification Program (CVP) covers the same models in each of its three tiers. Defense Access, Red Team Access, and Specialized Access all include Claude Mythos, Opus, and Sonnet models starting with Claude Mythos 5.2, Claude Mythos 5.1, Claude Opus 5.5, and Claude Sonnet 5.5. What changes with the tier is how Anthropic adjusts the cyber safeguards on those models.